Twenty to 30 minutes was the time a sales operations advisor needed to put together even a routine quote, pulling from supplier platforms and internal systems, with every manual step risking an error that could reach the customer. That was quoting at World Wide Technology (WWT) before Claude, as Anthropic's case study describes it. Selling hardware and software to Fortune 100 customers is "very complex and very customized," in the words of Greg Schloemann, a VP in the company's AI Transformation Office.